**How an MCP tunnel CA qualifies for removal**

Being absent from a list of in-use fingerprints is what makes a certificate authority (CA) removable from a Claude Enterprise MCP tunnel. That list holds what the installs report plus old CAs a proxy might still serve, and an Owner or Primary Owner checks it against the non-revoked CAs under **Certificates**. Timing matters too: wait out any replacement in progress, and get a passing tool call test on the remaining CA from each install that requires one. Together these steps form the procedure "Revoke an unused certificate", valid for research preview tunnels from release 3.0.0.